SEP-2085, created on 2025-12-05, explains why its amendment process for Model Context Protocol (MCP) governance assigns roles as it does. Proposal authority is limited to Lead Maintainers in order to prevent the governance churn that frequent amendment proposals would cause, while ensuring that those with the deepest investment in the project can drive necessary changes. Approval requires two-thirds of the Core Maintainers so that an amendment has broad support from the people actively governing the project. The SEP presents this design as a balance between stability and adaptability.